**Approving, refusing or questioning a model switch in Claude Code**

While the prompt cache is warm, Claude Code displays a confirmation before changing models, and a hook can bypass it by answering `"allow"`. Answering `"deny"` cancels the change, and `"ask"` puts the choice to the user. The answer goes in `permissionDecision`, with an explanation in `permissionDecisionReason`, both nested in `hookSpecificOutput` just as PreToolUse hooks do it. The event is PreModelSwitch (v2.1.251 onward), which fires before a requested switch. It rejects three things: the `"defer"` value, `updatedInput` and `additionalContext` are not accepted.

```json
{
  "hookSpecificOutput": {
    "hookEventName": "PreModelSwitch",
    "permissionDecision": "deny",
    "permissionDecisionReason": "Opus 4.6 is retired for this project. Use a newer model."
  }
}
```